**Question:** My manager wants a rollback plan before we move our Sign in with Claude app from ES256 to RS256. Is it a one-way door, and what does it touch?

**Answer:** It's reversible: set **ID token signing algorithm** back to **ES256** on the app's **Settings** tab in the Claude Console. As for scope, the switch applies to ID tokens from sign-ins and from refreshes, so both paths need to handle RS256. It leaves the `sub` value unchanged, and it doesn't revoke refresh tokens. Add two more items to the plan: the switch requires the Admin role, and it takes effect within 2 minutes, during which tokens might use either algorithm. Sign in with Claude is a Beta Service and can change.